**Is an archived dream gone for good?**

*New to this. I archived a dream through the Claude API and now it's not in my list. I read that archiving can't be undone, so I guess it's deleted and I've lost it?*

It isn't deleted. In the Dreams API, which is in research preview, archiving hides a dream from the default list of dreams, which is why it stopped showing up. The dream, an asynchronous job that writes a reorganized version of a memory store, can still be fetched by its ID, the value that starts with `drm_`.

The irreversible part is the archiving itself: you can't unarchive the dream. Save the IDs of dreams you might want to look at later, so that you can retrieve them directly.